`AnalyticsOfficeProductMetrics` is the type of each Office product object (`excel`, `outlook`, `powerpoint`, `word`) under `office_metrics` in the Claude API's List User Activity response (`GET /v1/organizations/analytics/users`). Its Office Agent fields are `connectors_used_count` (MCP connector invocations), `distinct_connectors_used_count`, `distinct_session_count`, `distinct_skills_used_count`, `message_count` and `skills_used_count` (skill invocations). The distinct connector and session counts are approximate in date-range mode, with typical error under 2%, and null on aggregated rows where they cannot be computed. A Claude Enterprise plan and the `read:analytics` scope are required.